# Troubleshooting: a Claude Tag setting changed after `terraform apply`

These entries cover the Claude Tag channel and workspace resources in the Anthropic Terraform provider. The underlying Claude Tag API is in beta, for Claude Enterprise organizations only.

**Instructions edited in Slack disappeared.** An apply reverts edits made in claude.ai or Slack to `enabled`, `instructions`, `model`, `environment_id`, and `guest_policy`. A declared setting returns to the declared value, and an undeclared one is cleared. To let future edits stand, list the setting in the resource's `lifecycle` block:

```hcl
lifecycle {
  ignore_changes = [settings.instructions]
}
```

To stop most such edits from happening, ask an organization owner to turn on Claude Tag read-only mode. The provider isn't blocked by it.

**Claude turned on in a channel where it was off.** The channel probably stored `enabled` as `false` while the configuration left it out. Clearing that value turns Claude on unless the inherited value is also `false`, because Claude is on when no settings level sets `enabled`. Add `enabled = false` to `settings`.

**Claude turned off after an apply.** A stored `true` that gets cleared switches Claude off when the inherited value is `false`.

**Settings vanished on a new channel resource's very first apply.** This happens when the channel was already set up in Claude Tag: the first apply clears omitted settings, even those named in `ignore_changes`. Importing the channel beforehand reveals the stored values, which the plan's warning doesn't list.

**Reply mode didn't reset when it was deleted from the configuration.** That is expected. A channel's `reply_mode` retains its value when omitted.